**Same answers, bigger invoice: check the inherited prompt**

An online furniture shop swapped the model behind its returns assistant for a newer Claude release and left the two-year-old system prompt untouched. Resolution quality looks the same, but each conversation costs more.

The prompt is a likely cause. Prompts written for an older Claude model make a newer one over-work. Anthropic measured this in a support-desk evaluation: prompts carried over unaudited cost noticeably more per ticket on the newer model, with no change in accuracy. The audited versions were cheaper, and in one migration they were also more accurate.

So a model migration on the Claude API should include a review of the prompt text. The `prompt-audit` subcommand of the `/claude-api` skill does this, returning a report and a proposed diff. Current figures are on Anthropic's Cost Optimization page; validate any edits against the shop's own eval.